Across five platforms, interleaved thinking (Claude's reasoning between tool calls) has available status in the Messages API for a shared set of nine models. The platforms are the Claude API, Amazon Bedrock, Amazon Bedrock (bedrock-runtime), Claude Platform on AWS and Claude Models on Google Cloud (Anthropic managed). The models are Claude Fable 5.1, Claude Fable 5, Claude Opus 5.5, Claude Opus 5, Claude Opus 4.8, Claude Opus 4.7, Claude Sonnet 5.5, Claude Sonnet 5 and Claude Haiku 5.5. Each of these platforms also lists further models.